Plugins that a member or an organization switches on in claude.ai also arrive in the Claude Code CLI. They are called synced plugins, and separate controls govern them. An administrator shouldn't expect Claude Code's managed plugin keys (`extraKnownMarketplaces`, `enabledPlugins` and the like) to enforce those claude.ai toggles. Those keys are also not configurable from the plugins page under **Organization settings** in claude.ai.